**Q: Long category names on a bar chart. Tilt them or not? Asking about the claude-tag-data-viz graphing skill.**

The graphing skill in the claude-tag-data-viz plugin has two defaults that apply. Labels on the x axis get rotated only when they would otherwise collide, so short labels stay horizontal. When the category names are long, the skill points to a different layout: they read better on a horizontal bar chart. For a chart with labels such as A, B and C, nothing is tilted. For a chart whose categories have lengthy names, Claude would consider turning the bars sideways. The skill treats both rules as defaults of good charts, and Claude may deviate from them when the data argues for it.